**How do I refresh a whole set of plugins that I imported from a marketplace ZIP in Claude for Government? Anything to watch for?**

Upload the newer marketplace archive through **Add plugins** on the **Plugins** card, and use the same **Tag** as before. The upload preview fills in the **Tag** from the marketplace's name.

Watch for removals. If a plugin under that tag is missing from the new archive, Claude for Government removes it, unless you choose in the preview to keep it. Check the preview before finishing if the publisher dropped a plugin that your members still rely on.